**My Android build can't find `ZoomVideoSDKDelegate`. I point to the Flutter plugin with a local path, so I shouldn't need to add Zoom dependencies to my own app, correct?**

That assumption is mistaken. The Flutter troubleshooting guide in the Zoom plugin for Claude covers this compile error, `ZoomVideoSDKDelegate not found`. Its symptom is a build that fails in generated plugin registration because `us.zoom.sdk.ZoomVideoSDKDelegate` is missing.

The guide's fix is to add the Zoom Video SDK Android dependencies in the host app module, meaning `android/app/build.gradle.kts` or the Gradle Groovy equivalent. It states that this applies even when you use a local plugin path dependency. A rebuild follows once the dependencies are in place.